A Rust program cannot add a Claude Tag Slack workspace or remove one through the workspace resource of anthropic-sdk-rust, Anthropic's Rust SDK, since no `create` method and no `delete` method is defined there. The program can read a single workspace, modify it, or enumerate the organization's workspaces. Those operations are `retrieve`, `update` and `list`, and together they form the whole method set of the beta accessor `client.beta().organization().claude_tag().slack_workspaces()`.

```rust
// params is a SlackWorkspaceUpdateParams
client.beta().organization().claude_tag().slack_workspaces().update(params).await
```